**My machine has `ANTHROPIC_AUTH_TOKEN` set but no API key variable. Will the Anthropic Java SDK accept that for Claude Managed Agents, or must I paste a key into the code?**

The token variable is enough, and no key should be hardcoded. Build the client this way:

```java
import com.anthropic.client.okhttp.AnthropicOkHttpClient;

var client = AnthropicOkHttpClient.fromEnv();
```

`fromEnv()` resolves credentials from any of three places: the `ANTHROPIC_API_KEY` environment variable, the `ANTHROPIC_AUTH_TOKEN` environment variable, or a profile set up with the CLI command `ant auth login`. This is the default way to initialize the client and the preferred one for local development. The resulting `client` is what you use for beta Managed Agents calls such as `client.beta().sessions().create`.